**Two reasons an agent skips a skill**

An agent that supports Agent Skills should leave a discovered skill out, and record the error in its log, in two situations. One is YAML in `SKILL.md` that cannot be parsed at all. The other is an absent or blank `description`, which matters because the model learns about available skills through their names and descriptions. Problems such as an overlong or mismatched `name` only produce a warning. The two skip conditions are the hard limits within the approach known as lenient validation.